The blueprint behind Anthropic's commerce agent guide is open source, and it serves two kinds of agent: shopping agents and merchant agents. It is not tied to a single way of building with Claude. The blueprint runs on the Messages API, on the Claude Agent SDK, and on Claude Managed Agents, which are all three of the Claude build paths. The guide is one of Anthropic's in-depth production guides to common use cases.